# On-call runbook: an email reports failing Claude span deliveries

Admins of a Claude Console organization can get email about OpenTelemetry destinations, the configured OTLP endpoints to which the Claude API sends spans. One kind arrives when a destination's deliveries keep failing or the API disables it. Another arrives when someone adds a destination or changes where or what it sends. This runbook covers the first kind.

1. **Read the state.** Find the destination in the **Delivery** column of the OpenTelemetry settings page. **Healthy** means the last delivery succeeded, **Failing** that it failed, **No data** that none has been tried, and **Disabled** that no spans are being received. Allow for a delay of up to a minute.
2. **If it shows Failing, hover for the error.** The API retries later, a limited number of times, after a timeout, an invalid address, a connection, TLS or DNS failure, or a `408`, `429` or `5xx` response. Other failures, such as a `401` from a wrong authentication header, get no retry.
3. **Watch the clock.** When every delivery fails for 24 hours, the API disables the destination. A `3xx` redirect from the endpoint also disables it.
4. **If it shows Disabled, hover for the reason** and repair the cause. Spans are dropped for as long as this state lasts, and they aren't sent afterward.
5. **Turn export back on.** Set the **Workspace** filter to **All**, click the destination, run **Send test**, and click **Enable**. Changing destinations takes the admin role; the developer role can view them.
6. **Verify.** Export starts again within about a minute. An old **Failing** error can remain in the column until the next delivery happens, so send a Messages API request in a covered workspace and check again.